**Security review asked: what happens to our Claude API access if somebody deletes the Google service account and recreates it with the identical name?**

The outcome depends on which claims your Anthropic federation rule matches. A Google service account can be deleted and a new one created later with the same email, so the `email` claim alone can't tell the old account from the new one. The `sub` claim holds the account's numeric unique ID, which Google never reuses. Pinning `sub` protects the Workload Identity Federation rule in exactly this scenario.

Match both claims:

```json
"match": {
  "audience": "https://api.anthropic.com",
  "claims": {
    "sub": "104892101234567890123",
    "email": "inference-worker@my-project.iam.gserviceaccount.com"
  }
}
```

Give `sub` the full ID. Never use `subject_prefix` for Google tokens, since a trailing `*` matches arbitrary service accounts across every Google Cloud project.